The runner in a minimal preserved-thinking eval on the Claude API replays a single configuration over a frozen set of conversations. It reports pass rate next to break share, the fraction of conversations that lost valid reasoning. Passing is decided per conversation by whatever is cheapest for the workload: a diff against golden outputs, a short rubric, or an automated checker. The eval, used for behavior-affecting fixes on models like Claude Mythos 5.2 and Sonnet 5.5+, has three arms, and they are approved as one budget.